**Q: Managed `PostToolUse` hooks in Claude Code fire on every tool call, even refused ones, right?**

A: Not since Claude Code 2.1.328. That version changed managed `PostToolUse` hooks so that they no longer fire for calls refused before they ran. For such a call, the hook produces no log entry, and it can't rewrite, block or stop anything there.

`PostToolBatch` is only a partial substitute. It gets most of these refused calls, which means not all of them, and the ones it does get are not marked as refused. A log built on managed `PostToolUse` hooks will therefore lack calls that were refused before running.